**A tagging script has to bring its own project IDs**

A script can't ask the project tag endpoints which claude.ai projects exist, because those beta Admin API endpoints for Claude Enterprise don't list projects. It still needs an ID for every project that it tags. The script can treat both kinds of project alike when it builds a request, as the ID occupies the same place for each. Projects in the new projects experience have IDs that begin with `chan_`, and classic projects have IDs that begin with `claude_proj_`.